An object with `"type": "bundle_domain"` and an `id` such as `apr_01SvpyRQK3nN6eH9uhRA7n1q` is an entry from a Claude Tag Bundle's list of allowed and blocked hosts. Next to those two fields, the example object carries `action`, `match`, `bundle_id`, `read_only` and the timestamps `created_at` and `updated_at`. The Claude API calls this object a Bundle Domain, and the beta List Bundle Domains endpoint returns it inside the `data` array.